An imported project survives the removal of its import if the user has started a chat, a task, or a Code session in it, provided Claude Desktop on third-party (3P) is at version 20.24353.0 or later. In those versions, a project that does get deleted takes its memory notes along. Both behaviors belong to the irreversible **Remove** button listed under **Import history** on the **Import & export** settings page.